**Q: We run on Claude Platform on AWS. I figured the Claude Code Analytics API works the same wherever Claude Code is deployed. True?**

No. The Claude Code Analytics API only tracks Claude Code usage on the Claude API, and other Claude Code deployments aren't covered. With Claude Platform on AWS, view Claude Code usage on the **Usage** page in the Claude Console instead. If your company mixes setups, treat the API's numbers as the Claude API portion of your total and not as a complete picture. Usage from people who sign in with Claude subscription plans such as Pro, Max, Team, or Enterprise is also missing from it, since that usage is attributed to their claude.ai organization.